**I know the Claude API wants the caching marker on my last tool. But my tools come from an MCP toolset and I have no idea which one ends up last. Am I stuck?**

No. Put `cache_control: {"type": "ephemeral"}` on the `mcp_toolset` entry itself. The Claude API expands that entry into its individual tools and applies the prompt caching breakpoint to the final expanded tool in the set. The rule exists for the reason you noticed: tool order within an MCP toolset is not under your control, so you mark the set as a whole and the API works out which tool comes last. The breakpoint still lands on a last tool, as with ordinary definitions, but you never have to identify it.